**Someone on my team shared an artifact with an outside email address. Does that show up anywhere I can query?**

It appears in the Compliance API activity feed as a `claude_artifact_invite_created` activity. That type is written when a member invites an email address outside the organization to an artifact, and also when a member re-invites one. To list these activities, filter the feed by type:

```
GET /v1/compliance/activities?activity_types[]=claude_artifact_invite_created
```

The activity is recorded in the organization of the artifact's owner, and its `actor` is the member who sent the invitation. Each record carries `claude_artifact_id` for the artifact, `claude_artifact_invite_id` for the invitation, `invitee_email` for the address the invitation was sent to, and `role`.